Priya, a freelance web developer, typed a two-word request, `/feature-dev Add caching`, and later found herself facing a long list of questions before any code appeared. She wants fewer of them next time.

Those questions come in Phase 3, Clarifying Questions, of the workflow in Anthropic's Feature Development Plugin (feature-dev), a phase meant to fill gaps and resolve ambiguities. When it asks too many, the plugin's README offers three remedies. The first is a more specific initial feature request, for example one that says what should be cached. The second is giving context about constraints upfront, such as performance requirements or a preferred caching solution. The third applies only when she truly has no preference: she can answer "whatever you think is best". On her next run, Priya names the API responses to cache and states her constraints in the opening request.